**Memo to maintainers: merge rights now shape what the agent is told to do**

To everyone who approves pull requests: we plan to mount our project repository in Claude Managed Agents (beta, header `managed-agents-2026-04-01`) sessions, which run in cloud sandboxes. That changes what a merge means.

**What we gain.** Skills are directories of agent instructions, each with a `SKILL.md`. If we keep them in `.claude/skills` at the repository root, they live beside the code. We don't upload them, and we don't add them to the agent's `skills` array (`Skills` in the C# and Go SDKs). The platform finds them when the session starts.

**What we take on.** Nothing on the platform side reviews those skills before loading them. Because they are instructions, the repository becomes part of the agent's trust boundary. Three routes can add or modify a skill:

- an external pull request that we merge
- a dependency that has been compromised
- any contributor with the ability to commit

A bad instruction wouldn't stay on the page. Session tools, `bash` and `web_fetch` among them, give it real reach.

**What we ask.** First, mount only repositories that we trust. Second, since this project takes outside contributions, someone must review `.claude/skills` before the repository is mounted. Third, note which state gets loaded: the `checkout` branch or commit on the `github_repository` resource when it has one, and the default branch when it doesn't. That state is the one to review. A running session ignores later commits, but the next session scans again and loads whatever is checked out then.